No answer and an HTTP 400: that is the default outcome when your own retry logic resends a refused Claude request to a different model and the credit attached to it cannot be redeemed. The Messages API rejects the call and does not fall back to regular pricing unless you asked for the `best_effort` mode. The value that failed is the `fallback_credit_token`, part of the fallback credit beta (`fallback-credit-2026-07-01`), which otherwise bills the retry as if the conversation had been on the second model from the start.